**Q: So I've got a job in anthropics/claude-agent-sdk-typescript that calls Claude and really can't run on the firewall runner, and now the hardening check is failing. What's the approved way out?**

Record an exemption. In anthropics/claude-agent-sdk-typescript, a job that cannot meet the egress-firewall runner protection (`runs-on: ubuntu-24.04-firewall`) or the auto permission mode protection (`--permission-mode auto`) is added, with the reason, to the matching exemption table in `.github/scripts/check_workflow_hardening.py`. For your job, that means the table matching the runner protection, with an explanation of why the job cannot use that runner. The repository's CLAUDE.md rules out working around `.github/workflows/workflow-hardening.yml` itself: "Do not skip or weaken the check."